**Decision guide: four ways to work with AgentMail**

AgentMail, a plugin in the Claude marketplace, gives an agent its own email address. Four of its components correspond to four different ways of reaching AgentMail, and the choice depends on where the work happens.

**Is the work application code in TypeScript or Python?** Choose `agentmail`. This component is for building with the AgentMail TypeScript or Python SDK (software development kit). Its workflows span inboxes, messages, threads, drafts, attachments, domains, allow/block lists, pods, webhooks and WebSockets, and they include programmatic agent sign-up.

**Is the work done from a shell?** Choose `agentmail-cli`, which operates AgentMail through the official CLI (command-line interface). It applies when the user wants commands for listing or creating inboxes, reading or searching mail, sending or replying, or managing drafts.

**Is the task connecting an MCP client, or fixing that connection?** Choose `agentmail-mcp`. MCP is the Model Context Protocol, and this component configures or troubleshoots the hosted AgentMail MCP server. The clients it names are Codex, Claude Code, Cursor, Claude.ai and ChatGPT, along with any other Streamable HTTP MCP client. Installation, OAuth and API-key headers are among its topics.

**Is the agent built on an agent framework?** Choose `agentmail-toolkit`. It adds AgentMail tools to frameworks by means of the AgentMail Toolkit, which comes in TypeScript and Python. The intended targets are Vercel AI SDK, LangChain, OpenAI Agents SDK, LiveKit Agents and MCP adapters.

MCP appears in two of these answers. The hosted AgentMail MCP server and the clients that connect to it belong to `agentmail-mcp`, while MCP adapters are listed under `agentmail-toolkit`.